When a user sets a cost limit per task at or below what a Claude API workload costs today, every eligible configuration already costs no more than the current setup, because eligibility requires fitting that limit. The fastest without added money is then also the fastest overall. In that case the two results of a measured latency search, normally shown side by side, are a single configuration, and the report states that they coincide.